**Two plugins, two adjacent system messages**

*Seasoned API user, new to this feature. Two independent plugins in our framework can each append a `role: "system"` message on the same turn. Should each plugin validate its own position?*

Validate after both have run, because the Claude Messages API judges consecutive `system` messages as one group. If any member carries content (a `text`, `tool_addition` or `tool_removal` block), the content placement rules bind the entire group.

The group must then directly follow a `user` turn or an `assistant` turn ending in a server tool result, precede an `assistant` turn or end the array, and not separate a `tool_use` block from its `tool_result`. Otherwise the request gets a 400 error. An empty message that only sets the effort level loses its looser placement once a content-carrying message sits beside it.